A logistics startup's shipment tracker queries several carriers per reply. The team uses the Claude API today and is weighing Claude Platform on AWS or Claude Models on Google Cloud (Anthropic managed), possibly with Managed Agents. They want to know whether multi-carrier lookups in one response carry over.

That capability is parallel tool use, and these three platforms share the same support. On the Claude API, Claude Platform on AWS and Claude Models on Google Cloud (Anthropic managed), it is available in the Messages API for all models. Through Managed Agents on those same platforms it is in beta, also for all models. One practical difference matters for planning: the Messages API has it on by default and allows `disable_parallel_tool_use: true` inside `tool_choice`, whereas in Managed Agents it is always on.